**Earlier thinking in resumed older Claude Code conversations**

Resuming a conversation that began on Claude Code 2.1.286 or a previous version may now lose the thinking the model produced earlier in it. This has been possible since release 2.1.318. The cause is that release's removal of a fix which had preserved such thinking, a fix first shipped in version 2.1.288.